A backend developer at a travel company is writing a thin HTTP wrapper for granting bots workspace access. He copied a header list from another integration and wonders which entries his function signature must force callers to supply.

For the Claude API's beta Add Workspace To Service Account endpoint, `POST /v1/organizations/service_accounts/{service_account_id}/workspaces`, two headers are defined and both are optional. `anthropic-version` is a string, sent for example as:

```
anthropic-version: 2026-10-21
```

`anthropic-beta` is an array of `AnthropicBeta` values. His wrapper can therefore model the first as an optional string argument and the second as an optional list. Authentication is a separate matter and is required: the request needs an OAuth access token with the `org:admin` scope, and Admin API keys are not accepted.